**Q: Is there sample code on GitHub for recording with the Zoom Meeting SDK for Windows?**

The zoom-meeting-sdk-windows skill, from the partner-built Zoom plugin in anthropics/knowledge-work-plugins, points to two Zoom sample repositories. One is meetingsdk-windows-raw-recording-sample, which holds the official raw data capture samples and lives at https://github.com/zoom/meetingsdk-windows-raw-recording-sample. The other covers local recording with Docker. The skill lists that one as meetingsdk-windows-local-recording-sample, but its link has the extra word "container" and goes to https://github.com/zoom/meetingsdk-windows-local-recording-container-sample. Choose the first for capturing raw data and the second for local recording with Docker.